**Who stores the screenshots when Claude operates a computer**

Screenshots and files produced while Claude works with a computer are captured on your side and kept in your own environment. Anthropic does not store them. This client-side design describes the computer use tool, which a `/v1/messages` request includes as the `computer` toolset or tool. In the Messages API it is marked "Yes" for HIPAA readiness and "Yes" for both zero data retention arrangements: Legacy ZDR and EFS ZDR (Enterprise Frontier Safeguards, in beta). The rating is specific to the Messages API and doesn't describe Claude Managed Agents.